`fallback-credit-2026-07-01` is the beta header that turns on fallback credit, the Claude Messages API feature that lowers the cost of retrying a refused request on another model. The feature is in beta, and the header belongs on two calls: the original request and the retry. With the Python SDK, it goes in the `betas` list of `client.beta.messages.create`:

```python
client = anthropic.Anthropic()
response = client.beta.messages.create(
    model="claude-opus-5-5",
    max_tokens=1024,
    cache_control={"type": "ephemeral"},
    messages=[{"role": "user", "content": "How do I prevent buffer overflows in C?"}],
    betas=["fallback-credit-2026-07-01"],
)
```